**Covered Models: the list of restricted Claude models**

Covered Models is the page that lists the Claude models available only through limited access programs, such as the Cyber Verification Program (CVP). These are known as restricted models. To learn where one of them can be used, an admin looks at that model's own page, which lists the platforms it's available on.